Why does the brewing manual keep getting billed as fresh input? A coffee roaster's developer asks this after a bulk job of tasting-note rewrites, sent through the Message Batches API, reuses the shared manual far less often than hoped. She had left the stored prefix at its default lifetime.

Prompt caching keeps a prefix for a minimum of 5 minutes by default, and a 1-hour cache is also offered. Batch requests commonly take between 5 minutes and 1 hour to complete, so the 1-hour cache is typically the better choice for batches.

She should send one request with the manual and a 1-hour cache block as its own batch, monitor it, and submit the others once it completes. A 1-hour write costs 2x base input tokens, against 25 percent above base for a 5-minute write, and batch hits stay best-effort.